**My code prepends the full orchestration mode text to every user turn. Is that how Anthropic does it?**

*I figured repetition keeps a Claude agent on track.*

No. Anthropic's Claude API example sends the full activation text, `MODE_ENTER`, exactly once, when the mode that makes subagent fan-out the default is turned on. Afterward it re-sends only a one-line refresher, and only after several user turns have passed. The Python file sets both the line and the interval:

```python
TURNS_BETWEEN_REFRESHERS = 10
MODE_REFRESH = "Orchestration mode is still on. Use the Workflow tool; see its standing consent section."
```

Workflow is the example's tool for running parallel subagents. Both strings travel as mid-conversation system messages, which only some models and platforms support.